The Small Business plugin from Anthropic warns in its "Absent is not zero" file that an empty result and a failed query look identical. Its skills are therefore told to cross-check before reporting nothing. If a label search returns zero but the label itself reports messages, the query is wrong, not the mailbox. The file adds that "No results" is a claim about the business and deserves the same scrutiny as any other.